Marta maintains a script at an insurance broker that sends PDF policy documents to Claude. She upgraded the `anthropic` Python package from `0.x` to version 1, and now `pyright` marks one import in her type hints as an error: `BetaBase64PDFBlockParam`.

Version 1 of the Anthropic Python SDK removed the deprecated type alias `anthropic.types.beta.BetaBase64PDFBlockParam`. Its replacement is `anthropic.types.beta.BetaRequestDocumentBlockParam`, which sits in the same `anthropic.types.beta` module. Marta changes the import and every annotation that uses the old name:

```python
# Before (0.x)
from anthropic.types.beta import BetaBase64PDFBlockParam

# After (v1)
from anthropic.types.beta import BetaRequestDocumentBlockParam
```

She then runs the type checker again. Both `pyright` and `mypy` flag almost everything that changed in the move to version 1, so their output works as a checklist for the rest of her upgrade.